A volunteer maintains the video page for a weekly book club where members drift in late and leave early. He wants newcomers to show up on screen and the video of departed members to be cleaned up.

Two events in the Zoom Video SDK for Web cover this. `user-added` signals that a new participant joined; the handler should fetch the participant list with `client.getAllUser()` and render video for users whose `bVideoOn === true`, meaning their video is enabled. `user-removed` signals that someone left; the handler reads `userId` from the payload and detaches that video. The Video SDK Web reference in the partner-built Zoom plugin (anthropics/knowledge-work-plugins) shows:

```javascript
client.on('user-added', (payload) => {
  const users = client.getAllUser();
  // Render videos for users with bVideoOn === true
});

client.on('user-removed', (payload) => {
  const { userId } = payload;
  stream.detachVideo(userId);
});
```